**Q: With two installs of our Claude Enterprise MCP tunnel, a session sticks to the install where it began, right? I planned to give each install different routes.**

No, don't build on that assumption. An install is one deployment of the tunnel stack on a cluster or host, and when a tunnel has several, any connected tunnel client can receive a given request. A session that began through install A may have its next request arrive at install B.

Two requirements follow. First, configure the same routes on every install, so different routes per install won't work. Second, each of your MCP servers has to accept a request belonging to a session that started through a different install. Confirm both before you bring the second install online.